**My integration test asserts that every Claude Opus 5.6 response has a `thinking` block, and it fails on "Hello, Claude". API bug?**

The assertion is the problem. Claude Opus 5.6 uses adaptive thinking (`thinking: {"type": "adaptive"}`), and in that mode Claude makes two decisions per request: whether to think at all, and how much. Thinking exists to help with very hard tasks. When a request doesn't need it, Claude can skip it, and the Claude API response then contains no `thinking` block.

Rewrite the test so a `thinking` block is optional. When such blocks do appear, they come before the `text` blocks, so the position of the answer can shift between responses. Look blocks up by their `type` field and assert on the `text` block.